**Why most OAuth scopes look hashed in RBAC role permissions**

Colons and slashes are routine in OAuth scopes, and both fall outside `[a-zA-Z0-9_-]`. Any scope with a character outside that set, or one that collides with a reserved form, is encoded by the server as a stable `{prefix}_{32-hex}` string, so most scopes come back from the Claude API's List RBAC Role Permissions endpoint in encoded form. That endpoint belongs to the role-based access control (RBAC) Roles API, which only Claude Enterprise organizations can use. Connector tool names in `tool_name` share the rule. The affected field here is `scope`, on resources of type `connector_scope`.